**Q: As an engineering lead, my understanding is that Claude Code's plan mode is a real gate, not just an etiquette we ask people to follow. Correct?**

That matches what Anthropic's AI-native SDLC playbook (August 2026) says. Plan mode enforces the order itself, because Claude cannot edit files until the engineer accepts the plan. Design review therefore happens before any code is generated, when changing course is still a matter of editing a document.

For the record, the plan and its revisions are logged along with who accepted it. Approval depends on risk: the engineer approves routine changes, and anything the organization classes as higher risk goes to a tech lead or architect.